A graduate student comparing code review tools finds a results table and wants to know what was measured and who did the judging before she cites any of it.

The table belongs to the pull request review crew, a team of Claude agents in anthropics/claude-quickstarts that finds, proves and fixes bugs in pull requests. Its authors tested it on 98 fresh pull requests from public Python projects. Of those, 58 contained known bugs, 73 in total.

Two different judges were involved. Each project's own later tests decided whether a known bug was fixed. The other real bugs, those that weren't on the authors' list, were graded by Claude models. The reported figures are means over runs, which is why a count can read 52.7 rather than a whole number. For the full table with every setup and the measurement method, she can read the project's `GUIDE.md`.